One wrong expected outcome in an eval means every later change gets scored against the wrong answer. To prevent that, Claude treats its own definitions of "done" as drafts: it lists each task on a single line with what it grades, hands the list to the person for correction and waits for a reply. This check is required by the Baseline step of Anthropic's single-agent-loop-kit, where the agreed tasks are written into `PLAN.md` as the main metric.